An operations engineer for an inventory-forecasting service sets up her own workers on a self-hosted Claude Managed Agents server. She plans to close the terminal and look up the credential again later.

That plan fails, because `cma-server-admin bootstrap`, the admin CLI command that creates an environment and its key, shows the key only once. It prints three export lines, a command that starts a worker, and the key's ID and expiry. Leaving out the start command and its comments, the output is:

```text
export ANTHROPIC_BASE_URL='http://127.0.0.1:8400'
export ANTHROPIC_ENVIRONMENT_ID='env_...'
export ANTHROPIC_ENVIRONMENT_KEY='sk-ant-oat01-...'
# key id: 'etok_...'  expires: '...'
```

She stores the key, its ID and its expiry in her secret manager right away. The environment key stops working after 365 days, so she must replace it before then.